One company login system issues tokens for a wiki, a calendar and Arjun's new MCP server for build logs. Arjun notices that a token obtained for the wiki passes his signature check, because the same system signed it.

An MCP server must reject tokens that weren't issued for it, and the token's audience is how it can tell. The audience names who the token is meant for, and in a JWT it is the `aud` claim. During authorization the MCP client sends a `resource` parameter set to the MCP server's URL, such as `https://your-server.com/mcp`. That `resource` value should become the token's audience.

Not every authorization server product does this by default. Some need a setting for it, and some let you configure the audience on a scope instead. Arjun finds the option in his product, then has his server compare `aud` with its own URL.